Work stays isolated between developers and accounts because every session gets a checkout of its own, even when several sessions are handled by the same process. That is how Anthropic describes the runners in Claude Code self-hosted environments: these long-lived processes on an organization's infrastructure may each serve multiple sessions, with a separate checkout per session.